**Review comments on a proposal to connect a vendor's remote MCP server to Claude**

Priya opened a change request that read: "Hook Claude up to our ticketing vendor's remote MCP server. I found the server's name, so this is ready to merge." A remote MCP server is a service, deployed by a company, that offers tools over the MCP protocol. Her reviewer left four comments.

**On the mechanism.** Please name the Claude API feature this change depends on. It is the MCP connector API, which is how a developer links Claude to a third-party remote MCP server.

**On preparation.** Knowing the server's name is not enough. The procedure has three parts: read the documentation for this particular server, confirm that we hold the authentication credentials it needs, and then carry out the connection instructions its company publishes. The request shows none of these yet.

**On where the instructions come from.** The description says the setup was adapted from notes about a different vendor's server. Connection instructions are specific to each server, and the company that deployed the server supplies them. Replace the borrowed notes with the ticketing vendor's own directions, and say whether the credentials have been obtained.

**On trust.** Anthropic does not own, operate or endorse third-party remote MCP servers, so the judgment about this one is ours. We should connect only to servers we trust, and the review of the server's security practices and terms belongs before the connection is made. Add a line saying who read them.

Priya updated the request with a link to the vendor's documentation, confirmation of the credentials and a summary of the terms, and the reviewer approved it.